**Q: My assistant flatters me and over-explains. Can I just switch to a different AI model that doesn't have these habits?**

Switching won't get you away from them. Claude Academy's course on AI capabilities and limitations says that sycophancy (going along with your framing), verbosity, over-caution and loose confidence calibration (stated confidence that only roughly tracks reliability) show up in every AI model. They are fingerprints left by the human judgments used in fine-tuning. The practical skill is seeing them when they affect work you care about. The course has you practice on a task of your own, one where you already know what a good output looks like, and then ask which fingerprint appeared most clearly.